`platform.claude.com/data-controls/residency` opens the Claude Console page for a workspace's inference geo settings, which govern where models may run. If the **Data controls** page appears instead, use its **Data residency** section. Choose the workspace in the dropdown beside the **Data residency** heading. Under **Inference geo**, pick permitted geos in **Allowed** and the fallback in **Default**. Click **Save**, then **Confirm**. When the menus are missing or disabled, your role might not permit the edit, so ask an organization admin to make it.